The `ant` CLI, the command-line tool for the Claude API, has an install script that works on macOS, Linux and Windows Subsystem for Linux (WSL):

```bash
curl -fsSL https://platform.claude.com/install/ant.sh | sh
```

On macOS, Homebrew is a second option, using the formula in Anthropic's tap:

```bash
brew install anthropics/tap/ant
```

Either command installs the tool used to sign in to Claude Platform and send requests from the terminal.